A publishing house removed a copy editor from its Claude Team plan when she left in the spring. She has now been rehired, and the administrator is hunting for a restore button so she doesn't begin from nothing.

On Claude Team and Enterprise plans, a previously removed member comes back through the ordinary process for adding someone new. An Admin or above does the following:

1. Goes to Organization settings > Members and clicks "Add member."
2. Enters her email address, which must use an allowed domain.
3. Selects a seat type and sets her role and permissions.
4. Clicks "Add members."

The detail that matters is the address. When the same email address she had before is used, her account history is maintained. The emailed invitation expires after 21 days.